During a traffic spike, the on-call engineer for a retail product-description generator considers a quick fix: spill overflow from unapproved merchants into the less busy workspace that serves approved ones.

The fix isn't allowed when that second workspace has Enterprise Frontier Safeguards (EFS) turned on. On Claude Platform, EFS applies to every request that passes through such a workspace, whichever customer sent it, and the platform's bucket holds the resulting safety data. Requests from a customer without EFS must never go there. The router should keep those merchants on the workspace without EFS, with their unmarked user profile's ID on each request, and any overflow rule should exclude the workspace with EFS on. For a merchant who is already on EFS and needs to leave it, there is a separate procedure for moving a customer's traffic off EFS.